SEP-2468, the Model Context Protocol (MCP) proposal created 2026-03-25 that recommends the `iss` issuer parameter in authorization responses, lists two reference implementations. The MCP Go SDK implementation is pull request #859 in `modelcontextprotocol/go-sdk`, at https://github.com/modelcontextprotocol/go-sdk/pull/859. The MCP TypeScript SDK implementation is pull request #1957 in `modelcontextprotocol/typescript-sdk`, at https://github.com/modelcontextprotocol/typescript-sdk/pull/1957.